**Is there something on the Claude marketplace that hooks an assistant up to Workable?**

Yes. The Claude marketplace has a plugin listing called Workable, with the tagline "Your AI assistant for Hiring and HR — inside Workable". It connects an AI assistant directly to Workable, and the component that makes the link is the Workable MCP server. That server supplies a set of named tools, such as `get_candidates` and `get_jobs`, through which the assistant works with recruiting and HR data. The listing page carries an "Add to Claude" link, which opens in a new tab.